**Q: Am I right that the Kiteworks MCP Server talks to Kiteworks through the Model Context Protocol, rather than being its own chatbot?**

Yes. The Kiteworks MCP Server is a connecting layer: it enables Large Language Model (LLM) applications to interact securely with your Kiteworks instance through the Model Context Protocol (MCP). According to its listing in the Claude marketplace, it gives AI assistants the ability to manage three kinds of things inside your Kiteworks environment, namely files, folders, and user information. The same listing says it does this "while maintaining enterprise-grade security," which is the listing's own description of the plugin.